**Users of my Claude support bot occasionally attach a photo halfway through a text chat, and the bot calls tools too. Can caching cope with all that?**

Prompt caching works alongside tool use and vision, and it is supported on all active Claude models, so the combination itself is fine. Two kinds of change break the cache, though. One is changing whether the prompt contains images: a chat that was text-only and then gains its first photo has made exactly that change. The other is modifying tool use settings between requests. For your bot, keep the tool use settings constant through a conversation, and expect the cache to break at the turn where images first appear in the prompt.